**Two Zoom settings that reveal chatbot credentials**

When a Zoom chatbot developer cannot locate a credential, a disabled feature is the cause in two cases listed by the Zoom plugin's team-chat setup guide. Switching the Chatbot toggle ON in the Features tab solves the case where the Bot JID is not visible. Enabling Team Chat Subscription in Features → Surface solves the case where the developer can't find the Secret Token, the value that verifies webhook signatures.